Late on a weeknight, an on-call engineer at a ticketing company sees checkout errors climbing. Her team already sends its observability data to groundcover, and she would like to work through the problem with Claude while drawing on that data. She also expects to need queries more involved than a one-line lookup.

The groundcover plugin, listed in the Claude plugin marketplace on claude.com, is meant for both needs. Its listing states the purpose in one sentence: "Investigate production issues with authorized groundcover observability data and compose advanced gcQL queries." The data it works with is authorized groundcover data, and gcQL is the language of the queries it composes.

To get it, she opens https://claude.com/marketplace/plugins/groundcover and selects "Add to Claude", a link that opens in a new tab.